Before a rollout in early December 2026, Lucia, who runs a research lab's compute machines, listed what she had to stage on them. Students open Code sessions on those machines over SSH from Claude Desktop, and she serves the required software from the lab's own mirror.

Claude Desktop v18.57950.1 (2026-12-08) required two items on SSH hosts: Claude Code 2.1.337, which was also the version bundled with the app, and the SSH helper version that begins with b64ef881a84f. Administrators who install these on SSH hosts themselves, or serve them from their own mirror, had to add both before computers updated. Until both were in place, updated computers might not start or reach SSH sessions there. Version 18.57950.0, which some computers got first, used the same Claude Code and SSH helper versions, so one staging covered both.